History and the live stream of a Claude Managed Agents session can overlap once a client reconnects partway through. An agent message present in both places would be handled twice unless the client compares event ids. With the beta API of the Anthropic Java SDK, the client collects every past `id` first and begins tailing afterwards. The collection is a `HashSet<String>` named `seenEventIds`:

```java
try (var stream = client.beta().sessions().events().streamStreaming(session.id())) {
    var seenEventIds = new HashSet<String>();
    for (var past : client.beta().sessions().events().list(session.id()).autoPager()) {
        Optional<Map<String, JsonValue>> obj = past._json().orElseThrow().asObject();
        seenEventIds.add(obj.orElseThrow().get("id").asStringOrThrow());
    }
    // then iterate stream, skipping ids found in seenEventIds
}
```